Reaching GitHub's full API from inside Claude Code takes a link between the two, and the official GitHub MCP server is what supplies it. That server, meant for repository management, carries the direct connection between Claude Code and GitHub's platform. In the Claude plugin marketplace, the plugin that offers this connection is listed under the name GitHub.